**Q: Did Anthropic ever add a way to check skills and plugins for malware? When was that?**

Yes, for Enterprise plans. Anthropic posted an entry in the Claude changelog on August 6, 2026, titled "Scan skills and plugins for malicious content on Enterprise plans." It announced a beta feature that lets an Enterprise plan automatically check third-party skills and plugins for malicious content when they are uploaded or edited. The changelog labels the entry as Beta and files it under the product Claude, the department Security, and the account type Enterprise.